**How to switch a Claude API agent loop to the 1-hour cache TTL**

Suppose a code-migration agent waits about 20 minutes between requests while a build runs. Requests that share a prefix and start 5 to 60 minutes apart fall in the window where the 1-hour TTL (cache lifetime) repays its 2× write price. On Claude Fable 5.2, Claude Fable 5.1 and their Mythos counterparts, a `max_tokens: 0` keep-alive request on the 5-minute TTL is usually cheaper, so weigh that option first.

**Step 1: start from the two-part setup.** The robust design for agent loops has an explicit `cache_control` marker on the last block of the static system prefix, plus automatic caching (the top-level `cache_control` field) for the conversation tail as it grows. The second part applies only on models and platforms that offer automatic caching. The marker gives the expensive shared prefix a read point that is guaranteed, no matter what later happens in `messages`.

**Step 2: set the TTL in both places.** The marker and the top-level field each default to 5 minutes, and changing one leaves the other unchanged.

```json
"cache_control": {"type": "ephemeral", "ttl": "1h"},
"system": [
  {"type": "text", "text": "<static agent instructions>", "cache_control": {"type": "ephemeral", "ttl": "1h"}}
]
```

**Step 3: verify the order.** Entries with the longer TTL must come before entries with the shorter one. The prompt renders as `tools`, then `system`, then `messages`, so the system marker precedes the automatic breakpoint at the tail. Setting `ttl: "1h"` only on the top-level field would put a 1-hour entry behind a 5-minute marker, which violates the rule. The opposite split is permitted: a 1-hour marker on the system prefix with a 5-minute tail.